On a Friday night, the database behind a genomics lab's agent deployment stops. The lab runs self-hosted Claude Managed Agents on Docker Compose, and its agents had spent the week downloading large sequence files for analysis. The developer on call finds the disk full.

On Docker Compose, each session has its own `/workspace` volume for the agent's files. These session volumes share the database's disk and have no size limit, so they can fill it and stop the database.

The remedy is to watch that disk and free space when it runs low. To find which volumes are largest, run:

```bash
docker system df -v
```

The command shows each volume's size. When clearing space, stay away from `docker volume prune --all` on the Docker host, since it deletes the files of live sessions that are between turns.